The `tres-data-collection-commit` skill, part of the TRES Finance plugin for Claude Code, instructs Claude to get explicit confirmation before it triggers a commit, the Tres Finance job that collects on-chain data for onboarded wallets. Claude first shows a short plain-text summary of the org, the collection mode and the wallets:

```
About to trigger a Commit in Tres Finance:

  Org:       Acme Labs
  Mode:      Full data collection (transactions + balances)
  Wallets:   All wallets in the org

Shall I run it now?
```

Only an affirmative reply such as `yes`, `confirm` or `go ahead` counts. Any other answer is treated as "not yet", and Claude asks what to change.